**One helper script for several MCP servers**

An IT administrator at a logistics firm keeps four nearly identical helper scripts, one per company MCP server, and every fix has to be copied four times.

For third-party deployments, Claude Desktop v3.6556.1 (2026-10-22) added `headersHelperArgs` and `envHelperArgs` to `managedMcpServers` entries. They pass arguments to the script named in an entry's `headersHelper` or `envHelper`. The administrator can point all four entries at one script and give each entry its own arguments.

Users may notice a related change from that release. For a remote connector with a helper script delivered by a bootstrap server, the approval prompt began showing where the helper's output is sent, and it asks again when that address changes. People who had already approved such a connector were asked once more after updating.